**Our trial has several clinical sites, a lab and a coordinating center, and data move between them. Whose data duties do we need to write up in the protocol?**

The NIH/FDA clinical trial protocol template in Anthropic's anthropics/healthcare repository asks for data handling and record-keeping responsibilities as they relate to the IND/IDE (Investigational New Drug or Investigational Device Exemption) sponsor if applicable, the award site, the clinical sites, the laboratories and the Data Coordinating Center (DCC). The description should cover roles in data collection, in review of data, trial materials and reports, and in retention of source documents, files and records. Coding dictionaries and reconciliation processes are also described, if applicable. When data are generated in one location and transferred to another group, the protocol should describe each party's responsibilities.